Messages such as **Failed to start Claude's workspace** or **Couldn't install Claude Code** are signs that Claude Desktop on third-party (3P) failed to download the VM workspace or the Claude CLI binary. One kind of Linux device has another possible explanation, which is a damaged file. That possibility applies when the device has the offline package, and the damaged file is one inside that package.